A museum's IT team wants an agent to file every new catalog record through a collections MCP server, signed in as the agent and with no secret to look after. The server supports workload authorization grants (WAG), and the museum has been granted access to this Claude Managed Agents beta on the Claude API.

Setup has five steps:

1. Create a vault, the container for credentials. With the Python SDK:

```python
vault = client.beta.vaults.create(display_name="Service accounts")
print(vault.id)
```

2. Use the printed ID to add a credential with `type` set to `wag`.
3. Copy the `issuer` URL from the `auth` object of the response.
4. Register that URL with the MCP server's authorization server and give the agent access.
5. Reference the vault when creating the session, exactly as with any other vault.